**Design note: control plane and data plane in a Claude Managed Agents application (Python)**

An agent in Claude Managed Agents is a persistent object. It carries a `model`, a `system` prompt and `tools`, it has a version, and any number of sessions can reuse it. That shapes how an application should be divided.

The *control plane* covers creating and updating agents and environments. The recommended owner of this work is the `ant` CLI: the definitions live in version-controlled files, and `ant apply` syncs them. The *data plane* covers starting sessions with an agent ID that was stored earlier, and it belongs to application code.

Some systems must provision agents programmatically. They can call `client.beta.agents.create()` from the Python SDK, where Managed Agents sits under the `beta` namespace. The call still goes in a setup step. It runs once, the returned ID is saved, and request handlers only read that ID.

A session cannot be started until its agent exists. Python's `client.beta.sessions.create` accepts two ways of pointing at that agent:

```python
# ID alone
agent=agent.id

# ID together with a version
agent={"type": "agent", "id": agent.id, "version": agent.version}
```

Occasionally one session needs a different model, system prompt or tool list from the stored agent. The `agent` parameter has an `agent_with_overrides` form for this purpose. The changed values apply to that single session and to no other, so a one-off variation gives a request handler no reason to call `agents.create`.